The LinkedIn Ads by Markifact plugin relies on Markifact's LinkedIn Ads MCP to build advertising material on LinkedIn. According to the plugin's Claude marketplace listing, that MCP builds campaigns, lead gen (lead generation) forms, and ads in three formats: image, video and document. One condition covers all of this work, which the listing states as "Every change waits for your approval."